**Setting `OTEL_LOGS_EXPORTER` to `otlp`**

`OTEL_LOGS_EXPORTER`, given the value `otlp`, adds a second destination for the log of a self-hosted Claude Managed Agents server: your OpenTelemetry collector.

```
OTEL_LOGS_EXPORTER=otlp
```

The server goes on writing to standard error, so the export supplements that output and doesn't replace it. Log lines can identify people, and the lines sent to the collector are no exception.